**Finding out when the default Opus model changed**

Marta leads a backend team and tracks which tools and models her engineers rely on. Near the end of July 2026 she wanted to know whether the Opus model that Claude Code chose by default was still the one from the week before.

It had changed. Claude Code 2.1.219, released on July 24, 2026, added Claude Opus 5 and made it the default Opus model. Its model ID is `claude-opus-5`. The release listed Claude Opus 5 with a 1M context window and with fast mode priced at $10/$50 per Mtok (million tokens).

To see whether an engineer's installation had reached that release, Marta could ask them to run:

```bash
claude --version
```